**Editing a file in Claude Code without a separate Read**

Claude Code can go straight to Edit on a file it has already viewed through a search command, skipping the extra Read step that earlier versions demanded. Release 2.1.160 (June 2, 2026) made this possible. The commands that count toward the read-before-edit check are `grep`, `egrep` and `fgrep`, when run on one file.